Every Thursday, a ski resort's staffing tool asks Claude to roster lift crews for the weekend, and the big holiday rosters keep failing. The tool's watchdog cancels a stream when no new characters have appeared for a while. The developer assumes the connection dies during long reasoning.

The connection is alive. While Claude thinks, the Claude API holds the stream open by sending events without text, for example `thinking_delta` events whose `thinking` string is empty. A watchdog that counts only visible characters misses them. The gap is easy to hit on Claude Opus 5.6 and Claude Sonnet 5.6, where even a reasoning summary arrives only after its block's reasoning ends.

There are two remedies: restart the timer whenever any event arrives, with text or without, or lengthen the timeout. The same applies to a proxy in the path if it times out while waiting for text.